Cortex Analyst, the Snowflake product that integrates Claude, gives customers several ways to work with their data, according to Anthropic's case study on Snowflake. Customers can obtain real-time insights from both structured and unstructured data. They can convert natural language queries to SQL on complex databases. They also get enterprise-scale conversational analytics with built-in governance controls.